**Q: We run an MCP server in several regions. What reliability and scaling risks come with a shared database for tracking server-initiated requests?**

Two groups of risks appear in MCP proposal SEP-2322 (created 2026-02-03), which examined using one persistent store to connect a client's response with a tool call in progress on a different instance. On reliability, the store becomes a critical dependency and a potential single point of failure, so it must provide high availability, replication and backup mechanisms. On scale, it becomes a bottleneck that limits horizontal scalability. For a geographically distributed deployment like yours, the proposal sees two choices: expensive global replication or sticky routing. SEP-2322 is a Final proposal preserved as a historical record, and the current MCP specification governs actual requirements.